Pass, Evaluate and Fail are the three scores that one Claude plugin assigns when it audits a Google Analytics 4 (GA4) property. Its marketplace listing puts the number of checks at 58 and says that each one is given one of those scores. The plugin that works this way is GA4 Audit by Markifact.